**Seeing longer status notes but not the deliberation**

An accounting-software company embeds a Claude Opus 5.6 coding agent that fixes customers' spreadsheet macros. The developer wants the agent's longer status notes in a side panel, without the model's internal reasoning, yet those notes seem to arrive with no content.

Claude Opus 5.6 returns any update longer than a sentence or two as a progress-update `thinking` block, and those blocks are empty by default. The Claude API fills them when the request uses the `thinking-display-updates-2026-08-18` beta together with this `thinking` value:

```json
{"thinking": {"type": "adaptive", "display": "updates"}}
```

Each progress-update block then holds a summary of its update, and the model's reasoning stays hidden, which matches what the side panel needs. The setting is a beta feature, so the request must include that beta along with the `thinking` value.